Scrolling past dozens of conversations to find the two where Claude is stuck waiting for an answer has become Nadia's least favorite part of QA work. She uses the Claude Code VS Code extension, and its sessions list in the Activity Bar can be narrowed with filters at the top of the list. Filtering requires Claude Code v2.1.271 or later.

Nadia clicks the funnel icon, which opens **Filter by status**, and checks the states she cares about. The choices include **Needs input**, **Working**, and **Completed**. Checking **Needs input** brings up the sessions waiting on her, and at the end of the day she checks **Completed** to review finished ones.

Archived sessions don't appear while any filter is on. When she later hunts for an archived conversation, she has to turn the filters off first.